A utility company logs meter readings that technicians dictate in the field. Its schema joins a referenced definition with a second fragment, and the call fails:

```json
{ "allOf": [
  { "$ref": "#/$defs/meterId" },
  { "type": "string", "pattern": "^M\\d+$" }
] }
```

Structured outputs on the Claude API, which hold Claude's JSON to a schema, do support `allOf`, apart from two cases that return a 400 error. One is a contradiction between the schemas, such as different `type` values. The other is an `allOf` of two or more schemas in which one directly contains `$ref`, `anyOf` or `allOf`. The meter schema hits the second case, because its first member holds `$ref`. Writing the field out in one piece avoids the problem:

```json
{ "type": "string", "pattern": "^M\\d+$" }
```

Some rules and limits are different for Claude 5.5 and earlier models.